Finance at a sports-analytics newsletter wants research spending cut, while the editors want team histories to stay as thorough as Claude Fable 5.1 makes them. The developer is asked whether Claude Fable 5.2 satisfies both groups. In Anthropic's November 3, 2026 runs on DeepResearch Bench II, a research-agent benchmark, the pre-release Fable 5.2 was cheaper and scored lower at each effort level on the 44 fully graded tasks:

- `low`: 61% less per task, 5.8 points lower (95% interval -8.0 to -3.5)
- `medium`: 54% less, 7.0 points lower (-9.3 to -4.8)
- `high`: 20% less, 4.7 points lower (-6.4 to -3.1)

None of those intervals includes zero, so on this benchmark the move traded quality for cost. He runs both models on past newsletter topics and lets the editors weigh the difference before switching.